**How do I get alerted when a restriction on a customer's user profile starts or lifts? And if a profile vanishes from my filtered list, is it in the clear?**

You have to poll, because Anthropic sends no webhook events when an enforcement action (a restriction or ban on a Claude Platform user profile) opens or ends. List your user profiles at regular intervals with `enforcement_status[]=restricted` and `enforcement_status[]=banned`, save the results, and compare each profile's `enforcement_status` and `enforcement_actions` with the previous run.

A disappearance has two possible explanations. The user profile either shows no open action now, or it was deleted. Your alerting shouldn't report "restriction lifted" from the absence alone.